**Why the job list never appeared**

Nurse manager Colin wants to see the recurring tasks Claude runs for his scheduling team in Slack. He types `@Claude !scheduled staffing` and gets usage instructions. He then tries `@Claude !scheduled for this week` and Claude treats it as a regular request.

Both results follow from how Claude Tag (Claude working in Slack) reads the `!scheduled` command, which lists a channel's routines: its scheduled jobs, watched channels, and other standing work. If the single word after `!scheduled` isn't a channel mention or ID, Claude replies with how to use the command. Two or more added words make the message an ordinary prompt that starts a normal turn.

The forms that return a list are:

```text
@Claude !scheduled
@Claude !scheduled #other-channel
```

The first covers the current channel. The second covers another channel in Colin's organization that he is a member of.